**`processed_at` and `itertools.chain(history, stream)`**

`itertools.chain(history, stream)` joins past and live events into one sequence in the Python reference client for Claude Managed Agents async tools. It is needed because a stream sends only new events. On every connection the client opens the stream first, then builds `history` from listed events that have `processed_at`. It records all results in the history before handling anything. Its `handle` function skips event IDs already in a `seen` set and returns True when the turn is over; `note_result` records answered calls.

```python
with client.beta.sessions.events.stream(session.id) as stream:
    history = [e for e in client.beta.sessions.events.list(session.id) if e.processed_at]
    for event in history:
        note_result(event)
    done = any(handle(e) for e in itertools.chain(history, stream))
```